**`assume_role` on a Bedrock upstream**

`assume_role` lets an Amazon Bedrock upstream of the Claude apps gateway use Bedrock through a role you name, which can be in a different AWS account. The gateway uses its own AWS identity only to call `sts:AssumeRole`, then signs every Bedrock request from that upstream with the one-hour credentials STS returns. No long-lived access key crosses accounts. It requires a gateway running Claude Code v2.1.281 or later; an earlier one refuses to start when it finds the key. It also needs SigV4 source credentials, so the gateway refuses to start when `assume_role` is set beside `aws_bearer_token`.